# How to Build a Math Problem Set Under the `k12-lesson-plan-creation` Skill

The math reference of Anthropic's `k12-lesson-plan-creation` skill treats structural variety in practice problems as required. It gives Claude this procedure.

1. **Enumerate the cases first.** Before writing the practice problems (`shared.p1`..`pN`), list the standard's structural cases, running from the baseline case that every student must clear to the structurally hardest case, the one students most often get wrong.
2. **Identify the hardest case.** The skill's examples are start-unknown for K–2 story problems, a product smaller than both factors for decimal multiplication, the missing-leg case for the Pythagorean theorem, a midpoint or just-below-boundary number for rounding, and a linear-but-not-proportional relationship for proportionality.
3. **Give every case a required problem.** Each enumerated case becomes a numbered, required problem or the exit ticket, and the case is named in that problem's `teacher` facet.
4. **Do not count prose.** A case mentioned only in the SWBAT (the "students will be able to" goal), an anticipated challenge, a teacher move or the Discuss notes is not covered. If the plan's prose names a case, a numbered problem has to present it to students.
5. **Keep both ends.** An all-hard set fails coverage exactly as an all-easy set does.
6. **Keep required cases out of bonuses.** A case placed only in an optional extension or challenge add-on is one most students never meet.
7. **Match the number domain.** If the standard or SWBAT says rational numbers, at least one required problem uses fractions or decimals.
8. **Record the mapping once.** State which problem carries each case, exit ticket included, so a gap is visible at a glance.